You've sent a pause to a self-hosted Claude Managed Agents server and want to see the agent's state alongside the ID, environment and status of each session. Session status changes from a string to an object while the pause lasts, so the check should tolerate that. Run it as an administrator if you need every session, because other callers see only part of the list. This Python script does both jobs with `client.beta.agents.retrieve` and `client.beta.sessions.list`:

```python
client = Anthropic()

agent = client.beta.agents.retrieve("agent_local_011CYm1BLqPXpQRk5khsSXrs")
print(agent.to_dict().get("status"))

for session in client.beta.sessions.list(agent_id=agent.id, include_archived=True):
    print(session.id, session.environment_id, session.status)
```